**Q: I've been reading through the TRES Finance plugin's swap repricing skill, and it looks like the ASC 845 engine can run without the orchestration layer. Am I reading that right?**

Yes. The `tres-asc845-swap-reprice-skill` in the TRES Finance plugin for Claude Code has two scripts. `scripts/reprice_swaps.py` is the core ASC 845 repricing engine. The orchestrator imports it, and it is also usable standalone for lower-level repricing. `scripts/orchestrate_reprice.py` is the primary entry point: it parses the JSON returned by the TRES Finance MCP server, filters it, previews the result, and writes the plan and the mutations. A typical orchestrator run from the skill's `scripts/` directory looks like this:

```bash
python3 orchestrate_reprice.py \
  --input /path/to/swap_reprice_input.json \
  --account-name "Swaps Clearing Account" \
  --output /path/to/reprice_plan.json \
  --mutations-output /path/to/reprice_mutations.json
```